A banker who needs deal materials, a strip profile, a pitch deck, or a merger model can find a plugin in the Claude marketplace intended for that work. According to its listing, building these four kinds of output for investment banking workflows is what the plugin is for. It appears in the marketplace under the name Investment Banking.